A `prompts/list` result, which lists a server's prompt templates in Model Context Protocol (MCP) specification version 2026-07-28, has these fields in the specification's example: `resultType` set to `"complete"`, a `prompts` array, `nextCursor` for the next page, and the caching fields `ttlMs` and `cacheScope`. The example uses 600000 for `ttlMs` and `"public"` for `cacheScope`. With its prompt entry shortened to the name, it reads:

```json
{
  "jsonrpc": "2.0",
  "id": 1,
  "result": {
    "resultType": "complete",
    "prompts": [{"name": "code_review"}],
    "nextCursor": "next-page-cursor",
    "ttlMs": 600000,
    "cacheScope": "public"
  }
}
```